**Q: I'm new to this. I just want Claude to grab things from the web on the spot, nothing recurring. Which part of the Nimble plugin does that, and how far does it go?**

That is the job of the Web Expert skill in the Nimble plugin. It handles one-off fetches, real-time lookups and live research. It has four main abilities: extracting content from any URL, running web searches, discovering URLs through site mapping, and bulk-crawling entire sections of a website. Its reach therefore runs from a single page up to a whole part of a site. Mapping finds which URLs exist, and a bulk crawl works through a full website section.